**Q: I'm writing a Claude Code mod and want to log advisor calls. Those run on the API side, so I assumed my hooks can't see them. Right?**

They can see them as of Claude Code 2.1.290, released October 5, 2026. That version added `serverToolUses` to the result of a mod's `turn.step` hook. The field lists the tool calls that the API ran itself, namely the advisor. Each entry carries five things: the call's id, its name, its input, its start and its end. To log advisor activity, hook `turn.step` and read `serverToolUses` from the result.